Reading replies as raw text is how to check a revised Claude prompt in an app. The developer sends the new prompt with several inputs from the app, then looks at each reply in raw form so that every character the app would send is visible. On Claude Platform, the faults to look for are the ones the revision aimed to fix, such as Markdown the app can't show, a blank nobody fills in, or a detail users shouldn't see.